`stop_reason`, a field on each Claude API response, serves as the loop condition of a hand-written agent. While it equals `"tool_use"`, Claude has requested tools, so the code executes them, appends the results to the conversation and makes another request. Any other value ends the loop, and the code reads Claude's text. A Python outline, with `client`, `tools`, `messages` and a first `response` already created:

```python
while response.stop_reason == "tool_use":
    # run the requested tools and append their results to messages
    response = client.messages.create(
        model="claude-opus-5-6",
        max_tokens=1024,
        tools=tools,
        messages=messages,
    )

final_text = next(block for block in response.content if block.type == "text")
print(final_text.text)
```